**Shared environments under the unified HIPAA configuration**

A shared environment is a Claude Code cloud environment that an Owner creates for an organization, holding settings such as network access for the cloud sessions that run in it. When the organization has the unified HIPAA configuration applied, sessions in a shared environment don't get the domains that were allowed for personal environments such as **Default**. Each shared environment needs its own domains, and an Owner has to allow them by editing that environment.